An app that writes running-club training plans estimates each session's cost by multiplying all tokens by one model's price. The estimates stopped matching the bill once the agent, running on `claude-sonnet-5`, began consulting `claude-opus-5-6` for guidance.

That second model is the advisor in Claude Managed Agents (beta), and its consultations are billed at the advisor model's rates, not the agent's. The tokens show up in two places: the advisor thread's usage and the session's usage totals. To fix the estimate, the developer reads usage from threads whose `agent` is `{"type": "advisor", "model": ...}` and prices those tokens at the `claude-opus-5-6` rates. They are already part of the session totals, so adding the two figures together counts them twice.

Consultations also draw down a session budget, at the advisor model's list price. A budget's amount is in cents, so "500" means $5, and advisor spending counts toward that figure.